**Q: We just turned on TLS for an internal MCP server that sits behind our Claude Enterprise MCP tunnel. Changing the route from `http://` to `https://` is the whole job, right?**

A: Not quite. A route maps a name to a server's internal URL, and when that URL starts with `https://`, the tunnel stack's proxy settings need one more thing: either `include_system_cas` or a mounted `ca_file`. One of the two is enough. The proxy here is `mcp-proxy`, which the Helm chart calls `gateway`.

While you edit the route under `gateway.config.routes` in `values.yaml`, keep the URL in the form `scheme://host:port` with no path. A route such as `docs: https://docs-mcp.example.corp:8443` follows that form, and it still depends on one of those two settings.